**The four steps of qc_analysis.py**

`qc_analysis.py`, the complete pipeline in the single-cell-rna-qc skill of Anthropic's Bio-Research plugin (anthropics/knowledge-work-plugins), works through four steps:

1. Calculate quality control metrics: count depth, gene detection, and mitochondrial, ribosomal and hemoglobin content.
2. Apply permissive outlier detection using MAD (median absolute deviation) thresholds for counts, genes and mitochondrial percentage (MT%).
3. Remove genes detected in few cells.
4. Generate comprehensive before/after plots with threshold overlays.